**Two CMEK error codes in the Claude Tag API, side by side**

CMEK stands for customer-managed encryption keys. In the Claude Tag API, a beta for Claude Enterprise organizations (header `anthropic-beta: experimental-claude-tag-2026-10-21`), CMEK limits what can be stored in a Bundle. Two values of `error.details.error_code` report that limit.

Both are Bundle errors, the family that comes from requests to change a Bundle's instructions, repositories, plugins, credentials or domain entries. Like every error in that family, they carry status `400`.

| | `cmek_operation_unsupported` | `cmek_not_ruled_out` |
| --- | --- | --- |
| Organization | Uses CMEK | Uses CMEK, is approved for it, or has a setup in which Anthropic can't rule it out |
| Wording in the message | "uses" | "may use" |
| Refused for repositories and plugins | Adding | Adding |
| Refused for credentials and domain entries | Adding and updating | Adding and updating |

Each code has two possible messages, in which braces mark a varying part. These are the messages for `cmek_operation_unsupported`:

```text
{field}: entries cannot be added through this API for an organization that uses customer-managed encryption keys
```

```text
this API stores no {credential or domain} for an organization that uses customer-managed encryption keys
```

Those for `cmek_not_ruled_out` differ only in the verb:

```text
{field}: entries cannot be added through this API for an organization that may use customer-managed encryption keys
```

```text
this API stores no {credential or domain} for an organization that may use customer-managed encryption keys
```

The second code covers the wider group, so an organization that is only approved for CMEK can receive it. An organization that does use CMEK can fall under either description. The refused changes are identical, and so is the next step: ask the Anthropic account team what the organization can change.